`client.Organization.Plugins.Versions.Get` retrieves a single version of an organization plugin in the Anthropic Go SDK. It calls GET /v1/organizations/plugins/{plugin_id}/versions/{version} and returns `*anthropic.PluginVersion`. Although the path contains both a plugin ID and a version, the one positional string argument is the version, not the plugin ID. The final argument is an `anthropic.OrganizationPluginVersionGetParams` struct.

```go
client.Organization.Plugins.Versions.Get(ctx context.Context, version string, params anthropic.OrganizationPluginVersionGetParams) (*anthropic.PluginVersion, error)
```